**Memory tool: what the client implements**

The memory tool on the Claude API (`memory_20250818`) leaves the storage backend to the developer, who therefore controls what is stored and for how long. The model issues memory tool calls, and the client implements six commands:

- `view`
- `create`
- `str_replace`
- `insert`
- `delete`
- `rename`

A file-backed handler is one way to build the backend.